**Longtime Claude user here. Midway through a voice conversation, can I change models, and can I pin a particular version?**

Changing models is possible, but pinning a version is not. While you are in voice mode, Claude's beta feature for spoken conversations on all plans, tap or click the model selector to switch models during the conversation.

The selector has you choose a model, such as Sonnet, Opus, or Haiku, without picking a specific generation. The models on offer follow your plan, and Claude Fable is not currently available in voice mode.